# Side by Side: Two Ways to Keep a Managed Agent's System Prompt in a File

A Claude Managed Agents system prompt can live on disk under either of two Anthropic CLI (`ant`) workflows.

| | One-off `ant beta:agents create` | `ant apply` |
|---|---|---|
| Prompt location | A separate text file, loaded by an `@` reference | The Markdown body of the agent file |
| Config location | Flags and a stdin body | YAML frontmatter of the same file |
| Main pitfall | `--system "@path"` sends the path as written | `ant` older than 2.18.0 can refuse some agents and deployments |

**One-off creation.** Plain scalar flags do not reliably expand `@path`; `--content` on `beta:memory-stores:memories` shares the problem with `--system`. The prompt field therefore goes in a stdin body, alongside the flags:

```sh
ant beta:agents create --name "Researcher" --model '{id: claude-sonnet-5-6}' <<'YAML'
system: "@./prompts/researcher.txt"
YAML
```

**Version-controlled definition.** `ant apply` is the recommended flow. Every agent, environment, memory store, vault or deployment gets one repository file, every skill gets one directory, and the command syncs them to the Claude API. `ant --version` confirms that 2.18.0 or later is installed. This `agents/summarizer.md` defines an agent with both web tools switched off, and the text after the second `---` is its system prompt:

```markdown
---
name: Summarizer
model: claude-sonnet-5-6
tools:
  - type: agent_toolset_20260401
    default_config: {permission_policy: {type: auto}}
    configs:
      - {name: web_fetch, enabled: false}
      - {name: web_search, enabled: false}
---

You are a helpful assistant that writes concise summaries.
```

The body-as-prompt rule holds for agent files only. In `deployments/nightly.md`, the frontmatter is the deployment create body and the Markdown text is the message that opens each run.